# Decision guide: does this investigation draft trip the external-response gate?

Anthropic's claude-for-legal repository contains an employment-legal plugin whose internal-investigation skill drafts summaries of workplace investigations in Mode 5. The mode runs on `/employment-legal:investigation-summary` or the request "draft a summary for [audience]". The skill tells Claude to ask about the audience and about the decision or action being supported. Where the content is headed determines whether the skill's consequential-action gate, a confirmation step before drafting, applies.

**Will the document be used only within the organization?** Internal memos, HR summaries and leadership briefings of that kind do not trip the gate. One caution remains in force for them: a privilege marking on a document does not by itself make the document privileged.

**Is the content intended for an external response?** The gate applies to a charge response to the EEOC, DFEH or a state agency, an answer to a demand letter from plaintiff's counsel, a response to a regulator, or any formal complaint reply. Before producing such content, Claude is told to read `## Who's using this` in the plugin's CLAUDE.md.

**Is the role recorded there Non-lawyer?** In that case Claude is to deliver a warning and ask whether an attorney has reviewed the response. The warning names three legal consequences of responding to a demand, charge or complaint. Positions taken are admissions in later proceedings. Defenses can be waived inadvertently. Privilege over the underlying investigation can be lost. The skill adds that untrained replies to agencies and demand letters "regularly create more exposure than the underlying allegation did."

**Has the user given an explicit yes?** With a yes, drafting proceeds. Without one, the skill tells Claude not to produce the external-response draft.